A campground booking site wants one uncapped run of its scheduled agent to rebuild every site description before summer, with the spending limit restored afterward. The developer isn't sure that the removal can be undone.

It can. On a scheduled deployment (Claude Managed Agents, beta), which starts sessions on a cron schedule, sending `"budget": null` removes the per-run cap. Unlike a session, a deployment can be given a budget again later. Each SDK spells the null differently:

```text
Python      budget=None
TypeScript  budget: null
Ruby        budget: nil
Go          Budget: param.NullStruct[anthropic.BetaManagedAgentsBudgetLimitParam]()
Java        .budget(Optional.empty())
C#          Budget = null
PHP         requestOptions: ['extraBodyParams' => ['budget' => null]]
CLI         --budget null
Rust        .budget(Nullable::Null)
```

Budget changes apply to runs started afterward, so the developer removes the cap before the big run begins. A session that is already running keeps the cap it started with.